**Five of my project threads came back "blocked" or made weird assumptions. Do I debug each one?**

Probably not. In a Claude Code project (Projects are in public beta), Claude starts a thread for each task. When several of them assume something wrong, work around missing access, or stop with "blocked", the cause is usually one shared gap in the project's setup and not a separate problem in every task. Before you fix anything, find out which threads are sound. Send this in the project conversation:

```
For every open thread, list what you asked it to do, what it assumed or couldn't reach, and what it's waiting on.
```

Claude reads each thread and replies in the conversation.